**Reading the time of the last finished sync**

Arjun maintains a weekly status report for an e-commerce team and wants a "last refreshed" date for each plugin marketplace that is fed from Git. He needs to know exactly what the available timestamp measures.

The `anthropic_beta_plugin_marketplaces` data source in the Anthropic Terraform provider (public beta) gives each item a read-only `last_sync_ended_at`, in RFC 3339 format. It records when the most recent synchronization attempt to finish ended, whatever its outcome, so a recent time can belong to a failed attempt; `sync_status` reports the outcome of the most recent synchronization.

Two cases affect his report. For a repository plugin marketplace on which no synchronization has run yet, the attribute holds the time the marketplace was created. For a plugin marketplace that is not synchronized from a repository, it is null, and his column for that row stays empty.